**Q: My script got a 200 back after deleting a Code Artifact through Anthropic's Compliance API. That means the content is already gone at that moment, doesn't it?**

No, a 200 doesn't tell you that. From the Delete Code Artifact endpoint, `DELETE /v1/compliance/apps/code/artifacts/{artifact_id}`, a 200 response means that the deletion is initiated and the Artifact is claimed. Content removal completes asynchronously, so your script should record the 200 as the start of deletion rather than as confirmation that removal has finished. The asynchronous step doesn't make the operation reversible: the endpoint permanently deletes the Code Artifact and all its versions, and this cannot be undone.